**Odd one: the same `thenApply` lambda on a Claude future usually logs an SDK thread name, but now and then it logs my own thread. Is that a bug?**

That is expected in the Anthropic Java SDK, and timing decides it. Every client has a completion executor, the executor that starts async requests and processes their responses. Callbacks that were chained onto the `CompletableFuture` before the call finished, using methods such as `thenApply`, are run by that executor at completion. If the future is already complete when you attach the callback, the callback runs on the thread doing the attaching.

```java
CompletableFuture<Message> future = client.async().messages().create(params);
// still pending: completion executor; already complete: this thread
future.thenApply(message -> message.content());
```

A saturated default executor is another possible cause. When its 64 threads are all busy, work runs on the thread that submits it.